# Troubleshooting: you hit a usage limit in Claude Code

**Symptom.** Claude Code reports that you've hit a limit, possibly while you're connected over SSH to a machine where no browser can open a page.

**Step 1: see where the usage went.** Run `/usage` for session cost, plan usage limits and activity stats. Pro, Max, Ultra, Team and Enterprise plans also get a breakdown of what counts against the plan limits. Behind a Claude apps gateway that tracks spend, the command shows your spend through the gateway. The aliases `/cost` and `/stats` reach the same command, and `/stats` opens on the Stats tab.

**Step 2: arrange usage credits.** `/usage-credits`, previously named `/extra-usage`, opens your usage-credits billing settings in the browser. Team and Enterprise members who lack billing access get a different result: the command sends a usage-credits request to their admin from the CLI.

**Step 3: consider a higher tier.** `/upgrade` opens the upgrade page in your browser so that you can switch to a higher plan tier.

**If no browser can open the page.** Both commands print a URL, but the required versions differ.

| Command | Output | Version needed to print the URL |
|---|---|---|
| `/usage-credits` | The page's URL | v2.1.205 or later |
| `/upgrade` | The page's URL, above its sign-in prompt | v2.1.323 or later |

**Related case: the free deep reviews are used up.** `/code-review ultra`, whose alias is `/ultrareview [PR or branch]`, runs a deep multi-agent code review in a cloud sandbox. Pro, Max and Ultra include 3 free runs, and later runs require usage credits.